A contracts manager at a publishing house once missed the last day to cancel a subscription, and the company was committed for another term. He wants a regular warning that doesn't depend on his remembering to look.

The renewal-watcher agent in the Commercial Counsel plugin, part of Anthropic's claude-for-legal repository, is a scheduled agent that runs without being invoked. Its default cadence is weekly, on Monday. It watches the renewal register, the plugin's record of cancel-by deadlines, and posts what is coming up in the next 90 days. When a cancel-by window falls in 0–13 days, the agent applies red-flag escalation, so the closest deadlines stand apart from the rest.

If he needs the picture on another day of the week, he can run the interactive command `/commercial-legal:renewal-tracker`, which shows renewals in the next 90 days and their cancel-by deadlines.